**Subclasses of `BetaAbstractBrowserToolset20260801`**

`BetaAbstractBrowserToolset20260801` is the class that a hand-written browser driver extends in Anthropic's Python and TypeScript SDKs, where the browser toolset is in beta. The driver operates the browser. Its members are the individual browser actions, such as `navigate` or `screenshot`, and you override the ones your browser supports. The SDK sends the rest to the Claude API as disabled. If Claude calls one of them anyway, the SDK answers with an error and the run keeps going. A subclass that overrides `execute` is the exception, because the SDK then counts every member as implemented.